# Choosing a media type in Zoom RTMS

Zoom Realtime Media Streams (RTMS) lets an app take live media straight from Zoom's infrastructure over a WebSocket-based protocol built on open standards. No automated client has to join the meeting as a participant bot. What remains to decide is which of the five media types the app needs. This guide follows the formats and use cases listed in the Zoom plugin's `zoom-rtms` skill.

**If the app works with sound,** take the audio stream. It suits transcription, voice analysis and recording, and it comes in four formats: PCM (L16), G.711, G.722 and Opus.

**If the app works with video of the session,** take the video stream. Its listed uses are recording, AI vision, thumbnails and active participant selection. The formats are H.264, JPG and PNG.

**If the app needs what a presenter is showing,** take screen share. It arrives in the same three formats as video, H.264, JPG or PNG, and serves content capture and slide extraction.

**If the app needs the spoken words as text,** take the transcript. It is delivered as JSON text and fits meeting notes, search and compliance.

**If the app needs typed messages,** take chat. Like the transcript, chat is JSON text, and the skill pairs it with archiving and sentiment analysis.

The five types thus fall into three format groups: audio has its own four formats, video and screen share have three in common, and transcript and chat are both JSON text. Recording is listed as a use for both audio and video.